**The user began on Monday, yet `created_at` says Wednesday**

*Capture started for our organization on Wednesday. Also, a colleague's session that ended Tuesday is nowhere in the Compliance API list.*

Both follow from one rule: a local session (a Claude Enterprise session on a user's machine) is listed only if at least one of its Claude API calls was captured. The Tuesday session ended before capture began, so it has no captured call and is not listed. The Monday session was already running when capture began, so its `created_at` is the time of its first captured call.

Expect possible gaps inside listed sessions too. Individual messages can be marked as unavailable, for example when Anthropic's data-handling policies withhold their content.